**Your Anthropic account team and self-hosted Managed Agents**

The Anthropic account team is the contact for getting access to self-hosted Claude Managed Agents. If you have no access yet, send your request to them. A request isn't the route for everyone, though. A person who belongs to a Claude Console organization that already has access signs in to the Claude Console at platform.claude.com and then switches to that organization.